**After sending `user.define_outcome` to a Claude Managed Agents session, I still need a `user.message` to get it going, correct?**

No. A session is kicked off with either `user.define_outcome` or `user.message`, never both. The outcome event is itself the kickoff: its `description` states the task, and its `rubric` lists the criteria the harness grades each iteration against while the agent revises.

Choose by the shape of the job. One checkable deliverable, like a report, an artifact or a PR, calls for `user.define_outcome` by default. A `user.message` carries a plain instruction in text blocks, such as "Review the auth module". In the Python SDK, both events are sent with `client.beta.sessions.events.send(session_id=session.id, events=[...])`, and your kickoff should contain just one of the two.